A travel booking software provider serves Claude to agencies through Amazon Bedrock and is filling in a spreadsheet of where each agency's data lives. One agency did not qualify for customer-controlled storage, and the developer has penciled in the provider's own bucket as a fallback.

That row needs correcting. The provider is an Enterprise Frontier Safeguards (EFS) platform, and its agencies are end customers. EFS keeps retained prompts and responses in storage that the customer controls, but the bucket choice exists only for eligible end customers.

When an end customer is not eligible for EFS on Amazon Bedrock, their data is stored in Amazon's storage, and Amazon reviews the Safety Cases. The developer enters Amazon in both the storage column and the reviewer column for that agency. Eligible agencies are listed differently: whoever holds the S3 bucket and KMS key, provider or agency, stores the data and reviews.